**Continuous validation and false positives in Claude Code**

For Claude Code to keep checking its own work as it codes, it needs something to validate against again and again. The risk is false positives, which is why the user should confirm that the tests are a reliable source of truth before the handoff. Claude is able to write those tests on the user's behalf. The tip that covers this practice is to include a test suite.